Yuki takes over the pager on Monday morning and will read a single Slack message on the train before her first meeting. Nobody was present when the weekly summary ran, so there is no one to fill in the gaps.

The claude-tag-oncall plugin for @Claude Tag expects unattended output to stand on its own. Routine handoff runs, which summarize the rotation at changeover, always open with a fixed run-summary block. It lists four things: the window, the counts, the open items, and needs-a-human. Each such run also attaches at least one chart. The reason for both is that someone reading only that message, as Yuki is, should have the whole picture.